Who issued this, when, and what was done? Those three questions are answered in the metadata of a supported image, video, or audio file that Claude produced with the code execution tool on the Claude API and that was downloaded through the Files API. The issuer is Anthropic, the time is a timestamp, and the action reads "Claude provided this file at the request of a user and may have created or modified the file contents." You, your organization, and your request go unrecorded. This cryptographically signed record is the C2PA Content Credential manifest.